**Decision guide: choosing a ToolUniverse resource for a protein or gene question in Claude**

The ToolUniverse integration, a desktop extension in the Claude Desktop App, gives Claude access to third-party scientific resources. The kind of question determines which one fits.

**When the question calls for reference data, a biological database fits:**

- For knowledge about a protein, use UniProt.
- For a protein's structure, use RCSB PDB.
- For genomic data and annotations, use Ensembl.
- For GenBank, RefSeq or the SNP database, use the NCBI databases.
- For annotations of biological process, function and location, use Gene Ontology.
- For bioactive molecules and drug discovery data, use ChEMBL.

**When the question is about relationships, a research tool or API fits:**

- Links between a target and a disease come from OpenTargets.
- Protein-protein interaction networks come from STRING.
- Pathway and disease information comes from KEGG.
- Biological pathways are also covered by Reactome, a pathway database.
- Protein families and domains come from InterPro.

**When the question calls for a model, a biological foundation model fits:**

- ESM supplies protein language models.
- TranscriptFormer supplies single-cell foundation models.

A single question often spans the groups. Someone studying one protein could ask Claude for its UniProt entry, its domains from InterPro and its interaction partners from STRING. Work at the level of individual cells points to TranscriptFormer rather than ESM.

ToolUniverse only integrates these external resources and takes no responsibility for their accuracy, completeness or continued availability.